Anthropic's Compliance API separates an admin's plugin decision from an individual's. A user who enables or disables a plugin for their own account generates `claude_plugin_enabled` or `claude_plugin_disabled` in the results of `GET /v1/compliance/activities`. An org admin who changes a plugin's installation preference generates a different activity, one where the plugin's name (`plugin_name`) and its marketplace (`marketplace_id`) are strings that are not optional. That admin activity is `plugin_installation_preference_updated`.